**Q: I always thought moderation meant checking the user's message and nothing else. Is an inbound filter sufficient for our Claude tutoring tool?**

An inbound filter is half of the screening guardrail. For a non-promptable offering on Claude Platform, where the product enforces limits on what end customers can send or see, screening runs in both directions. Use a lightweight model to check what end customers send and also what Claude returns. Decline anything outside the task, so a tutoring tool turns down requests and replies that aren't about tutoring.

For the inbound side, Anthropic's guide "Mitigate jailbreaks and prompt injections" shows how to check what end customers send.